**Critical paths on Windows in Claude Code**

Critical paths are the directories Claude Code protects from `rm` and `rmdir`. On Windows they include drive roots and their top-level directories, such as `C:\` and `C:\Windows`. Three more forms require Claude Code v2.1.292 or later:

- the home directory's 8.3 short name, such as `C:\Users\LONGNA~1`
- spellings such as `\\?\C:\` and `\\localhost\C$`, which count as `C:\`
- a path that names a volume by GUID, since it doesn't say which drive it's on:

```bash
rm -rf '\\?\Volume{GUID}\work\build'
```